To find out whether a Claude Code session's auto mode classifier is running on the server, run `/status` and read the `Auto mode server` row, which arrived in version 2.1.278. Someone using Claude Code on Bedrock, Vertex, Foundry or a gateway who does not want the server-side classifier, the default there as of the same release, can opt out with this setting:

```
CLAUDE_CODE_AUTO_MODE_SERVER=0
```